**I've heard a `/loop` timer in a Claude Code cloud session dies when the container goes away. True?**

True. In a cloud session, a timer stops with its container. Claude Code 2.1.319 made this visible by adding a note to `/loop` confirmations in cloud sessions saying that the timer stops along with the container. The confirmation also comes with an offer of a loop that survives. If you need the loop to outlast the container, read the `/loop` confirmation and take that offer rather than counting on the timer. The note was added for cloud sessions specifically.